A finance lead at a company that sells a Claude-powered document summarizer hears that engineering is about to register every client individually with Anthropic. She asks whether this will change what the company pays or who gets billed.

The registration in question is a Claude Platform user profile, a record that lets Anthropic tell one end customer's requests apart from the company's own and from other customers'. On their own, user profiles change neither billing nor pricing. Creating them with `POST /v1/user_profiles` and sending each `uprof_` ID on that client's requests leaves both as they were.

One case connects profiles to billing. For a developer who uses Linked billing, the user profile is also how the customer to bill is identified. If the company uses Linked billing, the client's profile does that second job as well.